**Q: What's in the runner image of the claude-quickstarts Cloudflare Containers demo, and can I get a shell in one when something breaks?**

The image defined in `container/Dockerfile` is based on `debian:12-slim`. It adds the `ant` CLI, pinned by `ARG ANT_VERSION`, along with `rg`, `git`, `curl` and `jq`, and it runs as a non-root user named `sandbox`. For shell access, this setting in `wrangler.toml` lets you use `wrangler containers ssh` to enter a runner while debugging:

```toml
ssh = { enabled = true }
```

The demo's README treats this as a debugging aid and warns, "Turn it off for anything real."